A dynamic workflow in Claude Code moves the plan for a task into a script, which lets it apply a repeatable quality pattern in addition to running more agents. It can have independent agents adversarially review each other's findings before they are reported, or draft a plan from several angles and weigh the drafts against each other. The result is more trustworthy than a single pass. Workflows are on all paid plans (enabled in `/config` on Pro), Anthropic API access, Amazon Bedrock, Google Cloud's Agent Platform and Microsoft Foundry.